A student has added a small feature to an open-source demo and is ready to submit it. Before committing, he wants to know what the project expects from someone who changes the code.

The test README of the Browser Use Demo in Anthropic's claude-quickstarts repository sets out five requests for contributors who add new features or refactor. He should add corresponding tests for the new functionality and ensure all edge cases are covered. He should run the full test suite before committing and maintain more than 95% code coverage, the share of code that the tests execute. If the test structure changes, he should update the README.

One command from that README runs the full suite and produces a coverage report at `htmlcov/index.html`:

```bash
pytest tests/ --cov=browser_tools_api_demo --cov-report=html
```